**Q: Which tool names will I see from Minutes Conversation Memory?**

A: Minutes Conversation Memory, a Claude marketplace plugin for local meeting recording and recall, provides 34 tools. Those named in its listing can be sorted into three groups.

Capture: `start_recording`, `stop_recording`, `start_dictation`, `stop_dictation`, `start_live_transcript`, `process_audio`, `add_note`, `get_status` and `list_processing_jobs`.

Retrieval: `list_meetings`, `search_meetings`, `get_meeting`, `search_context`, `get_moment`, `get_screen_context` and `activity_summary`.

People and analysis: `get_person_profile`, `relationship_map`, `track_commitments`, `research_topic`, `consistency_report`, `get_meeting_insights`, `list_voices` and `confirm_speaker`.

These groups hold 24 names, so they are not the complete set of 34.